**Multi-shot tweet sentiment prompt for Claude that covers sarcasm**

Multi-shot prompting (including several sample input/output pairs) improves a Claude prompt that labels tweets "Positive" or "Negative". The improved prompt adds three things:

- A clear positive example: "Great game tonight!" → "Positive"
- A sarcastic example: "Oh yeah, I really needed a flight delay tonight! Excellent!" → "Negative"
- Context explaining why sarcasm should be treated carefully

The sarcastic pair shows Claude how to handle a tricky case, where the wording sounds upbeat but the sentiment is negative.